A special education co-teacher knows which hints give away too much. What he lacks is a short list of supports he can safely put on a math worksheet for students working below grade level.

Rule R4 in the math reference of Anthropic's `k12-lesson-differentiation` skill gives five, all meant to support thinking without revealing answers. Sentence supports are allowed, such as "I know ____ and ____. The part I don't know is ____." Visual organizers are allowed when matched to the mathematical concept. Manipulative or concrete prompts may bridge to the abstract task. Word banks are fine for vocabulary, but not for choosing the answer. Reduced complexity is acceptable when it comes with an explicit transfer step back to the original, for example: "Try with these first, then apply to the original problem."